**Q: How do I bring up the claude-cookbooks research agent locally as a long-running service, and where do the conversations get stored?**

Use the hybrid mode of the Tier 1 Local Docker setup for the Claude Agent SDK research agent. It is started with Docker Compose from the `docker` folder under `hosting`:

```bash
cd claude_agent_sdk/hosting/docker/
docker compose up --build
```

That command starts the FastAPI server, which takes messages over HTTP. It also mounts the host folder `./sessions` at `/data` inside the container. The mount is what lets conversations survive container restarts, since the data lives in a folder on your machine. With the server running, you send requests to it from another shell.